# Per-User Authorization Compared with Enterprise-Managed Authorization in Claude

Claude uses Model Context Protocol (MCP) connectors to draw context from an organization's work tools. Anthropic's June 18, 2026 announcement of enterprise-managed authorization changed how those connectors can be turned on. The earlier and later approaches compare as follows.

**The admin's part.** Previously, an admin enabled a connector for the organization, and that was the first of two required steps. With enterprise-managed authorization, the organization connects its identity provider (IdP) to Claude and selects the MCP connectors to enable, and the admin authorizes each connector once.

**The user's part.** In the earlier process, every individual user authorized the connector themselves after the admin had enabled it. This second step is the one the new feature streamlines. Users inherit access from the IdP groups and roles they already have.

**The first login.** An employee used to have an authorization left to complete. Under enterprise-managed authorization, the connectors are already in place when the employee logs in and first opens Claude, a result Anthropic calls zero-touch connector setup for the end user.

**Ongoing management.** The managed approach folds MCP access into the workflow admins use for the rest of their stack, which Anthropic summarizes as "provision once, scope by group, manage revocation through the IdP." Anthropic's claim is that connectors thereby come under the same security and access controls as everything else and do not form a separate surface to monitor.